The Claude Team plan for scientists pricing applies automatically to workspaces that were already on the discounted Team plan before August 27, 2026. For those workspaces, billing charges after August 27, 2026 use the new pricing with no action needed, and any seats added after that date are billed at the new pricing too. The workspace admin gets an email with the details. This automatic move does not cover a standard Team plan that is receiving the discount for the first time.